The Flint plugin, from the Claude plugin marketplace, connects to Flint's platform via MCP (the Model Context Protocol). Through that connection a user can create pages, update content, redesign sections and publish sites. All four activities can be done without leaving the terminal. Flint's platform provides an AI website builder, and the plugin is how a user directs it through natural conversation.